**Seeing which workspaces are on a telemetry destination's list**

To find out which workspaces an organization's telemetry destination has on its workspace list, send a GET request to `/v1/organizations/telemetry_destinations/{destination_id}/workspaces` on the Claude API. The entries arrive ordered from newest to oldest, so the most recent one leads the first page. This operation is called List Telemetry Destination Workspaces, and it sits among the beta organization endpoints of the Claude API reference.